**`option.WithoutOpenTelemetry()` in the Anthropic Go SDK**

`option.WithoutOpenTelemetry()` is passed to the Anthropic Go SDK client to disable the native OpenTelemetry tracing that version 1.81.0 added on 2026-10-14. That tracing creates spans with an app's global tracer provider, if one is registered, and gives requests trace context headers from the global propagator.

```go
option.WithoutOpenTelemetry()
```

Setting `ANTHROPIC_OPEN_TELEMETRY=false` is the alternative way to disable the same feature.